**Q: Am I right that modernize-verify also tests inputs the developers never tried? How many?**

Yes. The Code Modernization plugin's `/code-modernization:modernize-verify` command includes a fresh-input check, in which Claude invents inputs that development did not use and runs both the legacy and the new code on them. At least 10 must remain after any inputs the legacy system refuses are left out.

The inputs start from the edge cases that the business rules or the version deltas mention. Claude then adds boundaries (zero, one either side of a threshold, the largest size), empty and huge values, and unusual order.